Waiting a long time on a quiet connection carries a risk when calling the Claude API. Certain networks might close connections that have been idle for a while, which can leave a request failed or timed out with nothing received from Anthropic. A non-streaming call with a large `max_tokens` value is exposed to this, so avoid that combination in the Anthropic TypeScript SDK. The suggested alternative for longer-running work is the streaming Messages API.